Asking a session to "Summarize the open issues" from PHP, with the request visible under your own OpenTelemetry span, combines two steps. Activate your span first, so that the Anthropic PHP SDK span and the Claude API span end up nested beneath it. Then send the text as a `user.message` event through the beta method `$client->beta->sessions->events->send()`, passing `$session->id`.

```php
use OpenTelemetry\API\Globals;

$tracer = Globals::tracerProvider()->getTracer('my-service');
$span = $tracer->spanBuilder('summarize_issues')->startSpan();
$scope = $span->activate();

try {
    $client->beta->sessions->events->send(
        $session->id,
        events: [
            [
                'type' => 'user.message',
                'content' => [['type' => 'text', 'text' => 'Summarize the open issues']],
            ],
        ],
    );
} finally {
    $scope->detach();
    $span->end();
}
```